# Staying Connected During Long Work in Claude Desktop

A long session can be interrupted in two ways: the network link drops, or a credential runs out. Claude Desktop's July 2026 releases treated these separately, and the changes applied to different users.

The network side concerns SSH sessions in Code, which work on a remote host. Version 1.21459.0 (2026-07-14) stopped messages from hanging after the computer woke from sleep. Sessions also became able to recover from repeated disconnects, and a reconnecting indicator began to appear while the link was restored.

The credential side concerns third-party (3P) deployments, and its changes came in v1.19367.0 (2026-07-07). For people who sign in through Bedrock SSO or an AWS profile, the app added a "session expires soon" warning. Its purpose is to let the user re-authenticate before an error interrupts the work. The release also brought support for background agents: a long-running task stayed signed in after the access token from the organization's identity provider expired.

When a person does have to sign in interactively to Microsoft Entra ID for Azure AI Foundry, the administrator decides how that looks. The `inferenceFoundryAuthFlow` key, also new in v1.19367.0, defaults to `device-code`, which displays a code for the user to enter at `microsoft.com/devicelogin`. The alternative it shipped with is shown here:

```text
inferenceFoundryAuthFlow: browser
```

With `browser`, the system browser opens for an authorization-code sign-in that uses PKCE.